Alerting on new Safety Case and Safety Notice files in Google Cloud Storage takes a scheduled listing that flags each new object. Safety Cases are the investigation requests of Enterprise Frontier Safeguards (beta). When the Case bucket was set up with the Claude Console's Terraform file, your Anthropic organization ID is the first folder of each path, so point the listing at `<organization ID>/review-notices/` and `<organization ID>/review-cases/`. The JSON API method to call is `Objects: list`.